`hostPattern` is a source type for the `strictKnownMarketplaces` setting, which organizations use in Claude Code managed settings to restrict the plugin marketplaces developers can add. One `hostPattern` entry allows all marketplaces from a GitHub Enterprise Server instance (self-hosted GitHub, available for Team and Enterprise plans), so repositories need not be listed individually. Put the JSON in `managed-settings.json` or an equivalent MDM policy:

```json
{
  "strictKnownMarketplaces": [
    {
      "source": "hostPattern",
      "hostPattern": "^github\\.example\\.com$"
    }
  ]
}
```